Adding a data tool to a main agent while also wrapping a subagent as a tool would amount to two changes. So when the main agent lacks data tools, it makes do with the evidence contained in the subagent's result, and the omission is reported among the skipped items. Where inexpensive data is within reach, the main agent compares the subagent's conclusion with it before passing the conclusion on to the user. Anthropic's single-agent-loop-kit lays down this check in step 4 of its skill.